**Q: I wrote a small Claude Code mod last week. How do I get Claude to add a feature to it and let me try it without restarting?**

Launch the session with `--plugin-dir` pointing at the mod's directory, so that whatever Claude writes loads in that same session:

```bash
claude --plugin-dir ./first-mod
```

Then describe the change, for example `add a /tally-reset command to this mod that sets the tally back to zero`. Claude edits the hooks module, the JavaScript or TypeScript entry file whose functions Claude Code calls when events happen. It also runs `claude plugin validate` and fixes whatever that reports. The reload happens when Claude's turn ends, so `/tally-reset` is available as soon as Claude finishes. In `default` and `acceptEdits` modes, expect to approve each edit. Mods need Claude Code v2.1.287 or later.